**Allowing, blocking, or approving a tool call in Claude Code**

Whether a tool call in Claude Code goes ahead, gets stopped, or waits for someone's approval is settled by permission rules. An administrator who wants to define such rules can place them in managed settings. Rules written for Bash commands don't match every form a command can take, so some forms slip past them. Together these rules make up Claude Code's permissions system, a security feature built into the product.